Stop sequences and JSON schemas interact in Claude structured outputs. A stop sequence, text set on a request to end generation, cuts the JSON short only at a place where the schema allows that text. The inside of a string is one such place. Anywhere else in the JSON, the same text counts as output that doesn't match the schema.